The key-generation tool at an agricultural sensor company lists dozens of elliptic curves. A firmware developer, asked to create a root so that Claude can query the soil-moisture tools, is about to pick the unusual curve that the field devices use.

That choice should wait. The root will act as the certificate authority (CA) for an MCP tunnel in Claude Enterprise, and an ECDSA key on such a CA is limited to three named curves: P-256, P-384, and P-521. A curve outside that list doesn't meet the requirement.

Since this CA is new, the developer should use ECDSA P-384. ECDSA is also the one key type allowed under both certificate options: **Your own CA** permits only ECDSA, without a passphrase, and **Your own server certificate** permits ECDSA or RSA of 2,048 bits or larger.